Rohlik Group's annual supplier negotiations were shortened by one month after the online grocer began using Duvo's AI agents, which are built on Claude. Anthropic's case study reports that approximately 80% of the process was automated. The automated span ran from preparation through contract generation to ERP write-back, where ERP refers to the company's enterprise resource planning system.